Programs frequently keep protocol state in scattered variables with no enum to name it, and a tidy automaton drawn over them would be an invention. The instruction for that situation is to record each variable and the places where it is written. Dispatch structure, state-consulting guards and the mapping of handlers to states are likewise read out of the code, with documentation set aside. This is how the Claude Security plugin's Early Reachability Audit reconstructs the state machine as implemented.